**Sending image bytes to Claude from Python**

When a Python program already holds a JPEG's raw bytes, shown here as `image_bytes`, it can put them inside the Messages API request. Encode the bytes and decode the result to a UTF-8 string. Then build a `user` message whose `content` lists the picture and the question as two blocks. An image delivered this way uses the `base64` source type.

```python
import base64

image_data = base64.standard_b64encode(image_bytes).decode("utf-8")
user_message = {
    "role": "user",
    "content": [
        {"type": "image", "source": {"type": "base64", "media_type": "image/jpeg", "data": image_data}},
        {"type": "text", "text": "What is in the above image?"},
    ],
}
```